Admin API coverage on Claude Platform on AWS is partial. You can create, get, list, update and archive workspaces at `/v1/organizations/workspaces`, and manage external keys for customer-managed encryption keys (CMEK) at `/v1/organizations/external_keys`. The telemetry destination endpoints are available, as are the beta Usage and Cost Analytics API endpoints. Get and update on `/v1/organizations/compliance_settings` read and change the Compliance API setting. Nothing else is offered, which leaves out the rate limit, member, invite and API key endpoints.